**Why recovery has to be repeated on each turn**

An app inserts a message near the start of a Claude Opus 5.6 conversation, so the thinking blocks after it no longer match their recorded prefix and fail the prefix check. Turn 8 succeeds because the API was told to drop them. On turn 9 the app sends the same history, and those blocks are as invalid as before; they stay so as long as the inserted message remains. The instruction on turn 8 covered only turn 8. To keep recovering, the conversation's later requests must each send `"drop_block"` in `thinking.block_binding.prefix_mismatch_behavior` (beta header `thinking-binding-controls-2026-08-01`).